Over the past year, a home baker named Joon had worked out dozens of recipes in chats with Claude Haiku 4.5 on the Free plan. He had begun copying them one by one into a notes file, because the model had been taken out of his app and he wanted his own copy.

Copying by hand is unnecessary, because Claude lets him export his data at any time to keep a copy of his chats, including the ones made with Haiku 4.5. There is also no rush. When Anthropic removed Claude Haiku 4.5 from the model selector on the Free, Pro, and Max plans on October 29, 2026, in chat, Claude Cowork, and Claude Design, nothing was deleted, and his recipe chats are still in his account. Continuing one of them now brings replies from Claude Haiku 5.5.